**I'm new to Zoom Phone and a colleague asked me to "send the correlation IDs" for a failing call. Which values do they mean?**

Correlation IDs are the identifiers that let you trace one call across APIs and events. The phone reference in the Zoom plugin for Claude, a partner-built plugin in the anthropics/knowledge-work-plugins repository, names four to ask about when troubleshooting a Zoom Phone integration: `call_id`, `call_history_uuid`, `call_element_id` and the recording ID. Checking which of these are available is one of the reference's ask-first routing questions, so send whichever ones you have for the failing call.